Every week a postdoc in cell biology faces the same trade-off: an afternoon spent reading papers is an afternoon away from the bench, and an afternoon at the bench risks missing an important advance. He wonders whether anyone has built an organization around this problem.

Andrew White and Sam Rodriques did, when they founded the nonprofit FutureHouse. Both had lived through information overload in biological research as scientists, and they concluded that AI was the only viable path to scale the processing of scientific knowledge beyond human limits. Rodriques, Co-Founder and CEO, put it this way in Anthropic's case study: "Even if we had all the information we needed to understand how biology works, we wouldn't necessarily know it, because no one has enough time to read and synthesize all the scientific literature." FutureHouse uses Claude to power agents aimed at that problem.